A managing partner worries that the most advanced use of Claude at his investment firm would mean nobody looking at the work anymore. He asks his strategy lead what people would still do at the far end.

The answer in Anthropic's guide "The AI Investment Firm" keeps a person involved. The top level of its AI maturity curve is "Core business processes". There, Claude runs the process, and a person reviews the exceptions and approves the results before they are acted on. The guide describes the end state as Claude running a process end to end, "with a person checking the exceptions and a sample of the rest." The strategy lead can tell the partner that staff would review the exceptions, check a sample of the ordinary cases, and give approval before any result is acted on.